A match between what the user asks for and a Skill's description is the event that brings that Skill's instructions into play on Claude Platform. At that point Claude turns to bash and reads the main instruction file from the filesystem, and only then does the text occupy space in the context window. Without the match, the instructions stay on the filesystem. The file that gets read this way is `SKILL.md`, found in the directory of an Agent Skill.